Auto-update in Claude Code is a setting on each plugin marketplace, the catalog that a plugin is installed from. When a marketplace has auto-update turned on, the plugins installed from it update automatically. The work happens after a session starts: Claude Code refreshes the marketplaces that have the setting on and then updates the on-disk copies of the plugins that came from them.